**I administer Claude Code for our company. If I enable prompt spell checking centrally, can individual developers opt out in their own settings?**

They can't. Add `spellcheck` to one of your organization's managed settings sources:

```json
{
  "spellcheck": { "enabled": true }
}
```

This turns on spell checking of the prompt input for every user who receives those settings, and those users have no way to turn it off. Managed settings come first, ahead of `--settings` and user settings. To reverse the decision, set `enabled` to `false` in the same managed source or remove `spellcheck` there.

Claude Code relies on an external checker, so each machine still needs aspell, hunspell, or ispell on its `PATH`.